Farida works in operations at a bike rental company and needs a database query with several filters, plus a text-matching pattern for station codes. She finds it hard to spell out every condition in a message and wants to assemble the pieces while seeing what they produce.

Among the templates in the Playground plugin's playground skill, `data-explorer` is the one for data and query building. It covers SQL, APIs, pipelines, and regex (regular expressions, the patterns used to match text). Her database query falls under SQL and her station-code pattern under regex. The plugin produces a playground, a self-contained HTML file with interactive controls, a live preview and a prompt output. Farida sets the controls, examines the preview, then copies the generated prompt back into Claude.